Thirty days and 12 months are two of the thresholds that signal a regulation may no longer be in force. If the applicability or compliance date is more than 30 days past and nothing confirms it wasn't delayed, that is a red flag, and so is a rule older than 12 months. A third flag is a final rule that is politically contentious, because major rulemakings are often challenged. These three signs make up the rule-status check that `/regulatory-legal:policy-redraft`, in Anthropic's claude-for-legal repository, shares with `policy-diff`.